At a call center, Windows profiles lose their encryption keys between sign-ins, so agents retype an API key from a shared note every shift. Administrator Mei wants the ritual to end.

For Claude Desktop on third-party (3P), she should deliver the key through managed configuration. On Windows profiles that don't keep the user's DPAPI keys (the Windows secure storage) between sign-ins, a key saved in the in-app configuration window has to be entered at each sign-in. A key that managed configuration delivers, such as `inferenceGatewayApiKey`, is never stored in the `configLibrary/` files or encrypted by the app, so it can't become unreadable this way.

For users who don't have the key, Mei can use managed configuration or send an exported **JSON config** file to import. Wherever users type a key in, it should be kept somewhere they can get it again.